The average-conversation-length chart at a solar installer has been drifting toward zero. Digging in, the developer finds many conversations that load successfully yet contain no text, and he starts adding retries in case the fetch was cut short.

Retries will not bring the text back. When a user deletes a chat in claude.ai, the Claude Compliance API does not answer with 404. The chat remains readable, its `deleted_at` field is populated, and its message content is absent. The developer should test `deleted_at` and leave those chats out of the average.

A 404 `Chat conversation not found` signals something different: the chat might have been hard-deleted by a Compliance API call, removed under the organization's retention policy, or held by an organization the key cannot read. Code that waits for a 404 to spot user deletions will miss them.